**Q: I've written a few retry loops over the years, and my sense is that a first homemade version can actually make an outage worse. Is that a fair worry?**

It is, and Anthropic makes the same warning in its October 2025 article "How to integrate APIs seamlessly." Describing how teams build error handling by hand, it says the first retry mechanism tends to be too aggressive and creates cascade failures. The backoff strategy, meaning the rule for how long a client waits between attempts, then needs tuning once the team discovers that all clients retry at the same moment during outages. Anthropic characterizes this manual process as painful iteration, with production experience accumulating slowly across multiple API integrations.